**I wanted to add one skill to my Managed Agents agent, so I sent an update with just that skill in the array. The others are gone. Doesn't it append?**

Arrays don't append. In a Claude Managed Agents (beta) agent update, `tools`, `mcp_servers` and `skills` are each overwritten in full by the array you send. To add an item, send the existing entries together with the new one. If you omit the field altogether, the stored array is preserved.

Emptying one of these fields takes either an empty array or null. This Python SDK call removes all tools, using `None` for null:

```python
updated_agent = client.beta.agents.update(
    agent.id,
    version=agent.version,
    tools=None,
)
```